A bike-rental service has a support chatbot on Claude Haiku 4.5. It follows house rules in a system prompt, calls the company's own booking tools and returns JSON. The developer is about to switch to Claude Haiku 5.5 and wants to know what to check.

"Prompting Claude Haiku 5.5" on Claude Platform covers differences from Claude Haiku 4.5 in eight areas:

- effort levels
- search
- JSON output with your own tools
- early stopping in long agent prompts
- verification on coding tasks
- mid-turn user messages
- system prompt adherence in chatbots
- safeguard refusals

For this bot, system prompt adherence in chatbots relates to the house rules, and JSON output with your own tools relates to the booking calls. The developer reads the Haiku 5.5 guide first to see what to change in the prompt, then the general prompting techniques.